**I was about to tell Claude Cowork to "cut the pricing section and update the file." A coworker said that's risky wording. What's wrong with it?**

Both verbs have two readings. "Cut the section" can mean remove it from view or delete it from the file. "Update the file" can mean rewrite it or add to it. In Claude Cowork, whenever the wrong reading would be irrecoverable, be specific about destructive verbs like these and name exactly what you mean.

Clearer wordings look like this:

- "Remove the section from the draft, but keep the file."
- "Add a new appendix; don't rewrite the existing sections."

Each one states the action you want and also what must survive it. Before sending a prompt, scan it for any verb that could destroy something if misread.